A logistics group has two Claude Console organizations linked to its Claude Enterprise parent organization, one for route planning and one for warehouse tools. A developer wants event recording on both and hunts for a switch in each Console.

For linked organizations, the answer turns on the Enterprise Frontier Safeguards (EFS) and Enterprise Data Controls terms. Accepting them turns on the Compliance API for the organization.

Route planning has accepted the terms, so its Compliance API is already on, and it skips the standard setup steps in favor of a separate path for linked organizations with EFS.

Warehouse tools has no EFS, so there is nothing to turn on in its Claude Console. The developer has to ask whoever manages the parent organization to enable the Compliance API, or contact the account team. Enablement at the parent cascades to every linked organization.